`job/$server-environment-<environment-name>` is the Kubernetes Job whose log shows whether an environment key is missing from a restored self-hosted Claude Managed Agents database. `$server` holds the name of the server's Deployment, and the environment name is listed under `environments` in the server values file. Set `$server` in a second terminal, run the server's `helm upgrade` again in the first, and print the log while Helm waits:

```bash
server=$(kubectl -n cma-server get deployment -l anthropic.com/role=server -o jsonpath='{.items[*].metadata.name}')
kubectl -n cma-server logs job/$server-environment-<environment-name>
```